`retries_exhausted` can follow your answer to the last waiting call in a Claude Managed Agents (beta) session with async tools. The idle event has that reason when an `exhausted` error from outside a model request (a `session.error` event whose `retry_status` has the type `exhausted`) comes as the server starts to run the thread again. Scripts are still open at that moment, which departs from the usual pattern where a stop's own reason appears only if no script is open. The server ends all of those scripts when the thread next runs.